Elena writes the onboarding guide for her research lab. Some colleagues prefer that Claude Code not take over the whole terminal window, and she wants to give them the right command. An older draft of the guide already lists one, and she isn't sure it still works.

The `/tui` command is the one she needs. Claude Code 2.1.327 (November 17, 2026) added `classic` as the name for the non-fullscreen renderer, the display mode that is the alternative to fullscreen:

```
/tui classic
```

The earlier name was kept, so this also still works:

```
/tui default
```

Elena can put `/tui classic` in the guide for anyone on 2.1.327 or later. Colleagues following the old draft with `/tui default` don't need to change their habit.